The Solve Intelligence plugin for Claude has four tools named for patent law and standards, out of the nine on its Claude marketplace listing. They are `list_patent_law_and_standards`, `read_patent_law_and_standard`, `search_patent_law_and_standards` and `grep_patent_law_and_standards`. Each name begins with a different verb. The read tool ends in the singular `standard`, while the other three end in the plural `standards`.